**My understanding is that Anything uses Claude for its own operations too, beyond the agent customers see. Right?**

That's correct. Claude runs throughout Anything's stack: in the core product-building agent, in subroutines inside that agent, and in internal processes that improve development workflows. Apart from the customer-facing product, Anthropic's case study reports that Anything uses Claude to power agentic workflows in support, inbound sales and product feedback analysis. The company also uses Claude Code to improve parts of its own codebase.